A technical lead has to pick an AI provider for her team and wants to know how another small company compared the options hands-on. Super Teacher, an AI tutoring platform for elementary schools, ran regular internal hackathons and used them to evaluate AI models from Google Research, Meta, OpenAI and others. Founder Tim Novikoff reported the outcome in Anthropic's case study: "According to our engineers, Claude consistently outperformed other models." This is the judgment of Super Teacher's own engineers as relayed by its founder. The case study adds that performance and safety both mattered to the company because it works with young students, where reliability and trust are paramount.